A connect token that nobody remembers creating is listed on a 3D printing bureau's tunnel page. The Owner found it while checking the Claude Enterprise MCP tunnel for the print-queue assistant after a different token leaked.

A certificate or token is unknown when two things are both true: no cluster or host uses it, and no Owner recognizes it. The engineer confirms the first, and asking the other Owners confirms the second.

The Owner revokes an unknown item unless one exception rules that out. If a certificate authority with no recorded fingerprint might still be served by a running proxy, and a case for adding another CA to the expected list applies, no certificate on the tunnel is revoked. That exception covers certificates, so this token is revoked. Revoked or not, an unknown certificate or token means that the bureau responds to a compromised MCP tunnel.